`wait-for-egress-rule` is an init container for Claude Code self-hosted runner pods that use the self-hosted Agent Proxy (public beta) on Kubernetes. It holds the runner back until outside addresses are blocked and the proxy answers, and it requires three passing checks in a row. It exists because some network plugins apply a policy shortly after a pod starts.

```yaml
spec:
  initContainers:
    - name: wait-for-egress-rule
      image: <your-registry>/claude-runner:latest
      command:
        - timeout
        - "60"
        - bash
        - -c
        - |
          connects() { timeout 2 bash -c 'exec 3<>"/dev/tcp/$0/$1"' "$1" "$2" 2>/dev/null; }
          passes=0
          until [ "$passes" -ge 3 ]; do
            if ! connects "${KUBERNETES_SERVICE_HOST:?}" "${KUBERNETES_SERVICE_PORT:?}" &&
              ! connects 1.1.1.1 443 && ! connects 169.254.169.254 80 &&
              connects <proxy-host> 8443
            then passes=$((passes + 1)); else passes=0; fi
            sleep 1
          done
      securityContext:
        allowPrivilegeEscalation: false
        capabilities:
          drop: ["ALL"]
```

After 60 seconds without success, the init container fails and the runner doesn't start.